A procurement manager at a logistics firm is shortlisting security vendors. One candidate sells tools for adopting AI safely, and she wants to know whether its own staff actually work with AI.

The vendor is Cyera, a large North American cybersecurity company. Its AI Security platform discovers and classifies data everywhere that data lives, and it knows which AI agents and identities can reach it. Anthropic's Claude Enterprise case study on Cyera, which lists AWS as the partner, answers her question directly: Claude is the default way Cyera's roughly 1,500 employees work. The split follows job type. The R&D organization uses Claude Code, which engineers run from the terminal. Everyone else uses Claude Cowork, which offers agentic capabilities for non-technical knowledge work through an approachable interface.